Auction lot descriptions arrive messy, and a Go script asks Claude Opus 5 to tidy their spelling and capitalization. The script never mentions reasoning, and its author wonders whether the model reasons anyway and whether that can be stopped.

Claude Opus 5 thinks by default. When `Thinking` is unset in the Anthropic Go SDK, it runs adaptive thinking, deciding when and how much to reason, and its default effort is `high`. Thinking can still be switched off on this model:

```go
Thinking: anthropic.ThinkingConfigParamUnion{OfDisabled: &anthropic.ThinkingConfigDisabledParam{}},
```

One condition applies. Claude Opus 5 accepts `OfDisabled` only at effort `high` or lower, which includes the default. If the script also sets `Effort` under `OutputConfig` to `xhigh` or `max`, the request returns a 400. The line also has to go before a move to Claude Opus 5.5 or Claude Opus 5.6, which reject it at every effort.